**List Organization Rate Limits (Claude Platform Organization API)**

List Organization Rate Limits is an endpoint of the Claude Platform Organization API that lists the Messages API rate limits for your organization. It uses the `GET` method, and its path contains no identifier to fill in:

```
GET /v1/organizations/rate_limits
```

A separate endpoint, List Workspace Rate Limits at `GET /v1/organizations/workspaces/{workspace_id}/rate_limits`, lists the rate limits of a single workspace rather than those of the organization.